**We call Claude directly and also through Amazon Bedrock. Can I treat token counting's handling of mismatched thinking blocks as identical everywhere?**

Don't assume so. Anthropic documents this token counting behavior for the Claude API specifically. There, when a thinking block fails the prefix check (the test that content before the block is unchanged since Claude produced it), token counting:

- can return the 400 error "The block is bound to a different conversation";
- accepts `prefix_mismatch_behavior` with the beta header `anthropic-beta: thinking-binding-controls-2026-08-01`;
- leaves dropped thinking blocks out of the count;
- returns no `input_transformations` array listing what was dropped.

These four points are stated for the Claude API only, so verify on Amazon Bedrock, Google Cloud or Microsoft Foundry before your code depends on them there.